**Fewer writers, clearer growth**

Imagine a shared store of project conventions in Claude Managed Agents, used by coding sessions that only look things up and by one session that records new conventions. If all of them can write, any of them might explain a rising memory count, which matters because a memory store (beta) tops out at 10,000 memories. Allowing writes only from the recording session narrows the candidates to one. In practice, the recording session attaches the store with `read_write`, and the lookup sessions attach it with `read_only`.